A junior lecturer keeps postponing a difficult book chapter because he doubts he can pull it off. Before trying an AI writing tool, he asks what people who use one say it changes for them, and whether those people include academics like him.

Anthropic's case study on Lex, an AI-powered writing platform that uses Claude, reports on this. It says users consistently report three things: increased confidence, increased productivity, and more willingness to tackle challenging writing projects.

The case study describes Lex's user base as diverse, ranging from business professionals to academics to creative writers, and says the sentiment is shared across it. Academics are therefore among the groups named. The lecturer should read these outcomes as what users say about their own experience, as relayed in Anthropic's case study.